"Do I have to make everything public?" asks a developer whose laundromat chain collects fault reports by text message. The Java class for a report hides its state behind getters, and Claude is meant to populate it.

Making the fields public is unnecessary. For structured outputs, which hold Claude's reply to a JSON schema, the Claude Java SDK derives that schema from `public` fields and `public` getter methods when no annotations are present. A `private` field counts through its `public` getter, and the property name comes from the getter.

```java
static class FaultReport {
    public String symptom;

    private int machineNumber;
    public int getMachineNumber() { return machineNumber; }

    private String staffNote;
}
```

This schema has `"symptom"` and `"machineNumber"`, following the rule that `private myValue` with `getMyValue()` gives `"myValue"`. `staffNote` is left out, being non-`public` with no getter. Jackson's `@JsonProperty` would include it.